Recording Claude's reply comes first and running its tool calls comes second in a Go program that manages tool use manually. The history is a `[]anthropic.MessageParam`, while the reply is a `Message`, so a conversion is needed before the append. The Claude Go SDK performs that conversion in one call, `resp.ToParam()`, which makes the whole step the line `messages = append(messages, resp.ToParam())`.